`root-cause-capa`, a skill in the Claude for Manufacturing plugin that ranks candidate causes of a manufacturing defect, gives Claude two instructions for incomplete or evenly split evidence. If the sensor export does not cover the window in which the event occurred, Claude is to say so, under the rule "Do not reason from adjacent data as if it were the event." If the evidence supports two candidate causes equally, Claude is to present both and not break the tie artificially.